**List, Get, Delete and Test actions for telemetry destinations**

`ListAccountTelemetryDestinations`, `GetAccountTelemetryDestination`, `DeleteAccountTelemetryDestination` and `TestAccountTelemetryDestination` each authorize one route on Claude Platform on AWS. The List action covers the collection, while the other three address a single destination by its `{id}`. All four are account-scoped and use `Resource: "*"`.

```text
GET    /v1/organizations/telemetry_destinations            ListAccountTelemetryDestinations
GET    /v1/organizations/telemetry_destinations/{id}       GetAccountTelemetryDestination
DELETE /v1/organizations/telemetry_destinations/{id}       DeleteAccountTelemetryDestination
POST   /v1/organizations/telemetry_destinations/{id}/test  TestAccountTelemetryDestination
```